**Deciding whether Sunset Boulevard fits a presentation**

The theme-factory skill in Anthropic's anthropics/skills repository includes a theme file named `sunset-boulevard.md`, found under `skills/theme-factory/themes/`. Three questions help in judging whether this theme suits a given deck.

*Does the content match the recommended uses?* The file lists five under the heading "Best Used For": creative pitches, marketing presentations, lifestyle brands, event promotions and inspirational content. A deck promoting an event or pitching a creative idea falls directly on that list.

*Is the intended mood energetic?* Sunset Boulevard takes its inspiration from golden hour sunsets and is described as warm and vibrant. The presentations it is meant for are energetic and creative ones.

*Will warm accent colors work for the material?* Both of the theme's accents are warm tones. Burnt Orange (`#e76f51`) serves as the primary accent, and Coral (`#f4a261`) is the secondary warm accent. A presenter who picks Sunset Boulevard gets these two colors as its accents.

When all three answers are yes, as with a marketing presentation for a lifestyle brand that wants a lively, sunset-toned look, the deck matches what the theme describes itself as built for. A project outside the five listed uses is simply not among those the file recommends.